While drafting a fresh policy for an AWS key, a developer at a comic-book catalog service plans to mention only the workspaces the key serves today. That would be incomplete. The key is a customer-managed encryption key (CMEK) for Claude Platform and already protects data, so the replacement policy needs this statement for Anthropic to keep decrypting that data:

```json
{
  "Sid": "AllowAnthropicCMEKDecryptExistingData",
  "Effect": "Allow",
  "Principal": {
    "AWS": "arn:aws:iam::915198916910:role/anthropic-cmek-client-us"
  },
  "Action": "kms:Decrypt",
  "Resource": "*",
  "Condition": {
    "StringEquals": {
      "kms:EncryptionContext:anthropic:compartment_uuid": ["<COMPARTMENT_UUID>"]
    }
  }
}
```

In the array that holds `<COMPARTMENT_UUID>`, she lists the compartment ID of every workspace that the AWS KMS key is attached to now and of every workspace that it was attached to earlier.